**I passed `--base-url https://api.anthropic.com` when re-logging into my `admin` profile for Terraform. That updates the profile's URL, right?**

Not if the profile already existed. An existing `ant` CLI profile keeps the base URL of its first login. When you set up an organization-level credential for the Anthropic Terraform provider (`anthropics/anthropic`, in beta) on the Claude API, follow the `org:admin` login with an explicit update:

```bash
ant auth login --profile admin --scope org:admin --base-url https://api.anthropic.com
ant profile set base_url https://api.anthropic.com --profile admin
```

The second command is what sets the base URL on an `admin` profile whose first login used a different one. The login itself works only for an organization admin.